**Q: In what order should a Linked billing callback handler do its work?**

Once the customer approves, `auth.claude.com` sends their browser to your redirect URI. For Linked billing (a Claude Platform OAuth beta), your back end then works through four steps:

1. Confirm that `state` matches your stored value and `iss` is `https://identity.anthropic.com/users`. Stop if either is missing or wrong.
2. Look for an `error` parameter. If it arrived instead of a code, no connection was made.
3. Exchange the code immediately, with the PKCE code verifier, the redirect URI from your pushed authorization request and a client assertion. The code lasts 5 minutes.
4. Save what the exchange returns. It hands over the OAuth tokens a single time.